**Running and late results in one message, with an MCP call pending?**

*Claude Messages API, async tools. `stop_reason` is `tool_use`, and one `mcp_tool_use` block has no result. Allowed?*

Yes. When a response stops with `tool_use` and has an unfinished MCP connector or server tool call, answer its `tool_use` blocks in a single `user` message, as usual. A first result can have `status: "running"`, which makes that call async. Late results, the follow-up results of earlier async calls, can share the message:

```json
{
  "role": "user",
  "content": [
    { "type": "tool_result", "tool_use_id": "toolu_02", "status": "running", "content": "Build started" },
    { "type": "tool_result", "tool_use_id": "toolu_01", "content": "Job 12: 227 passed, 1 failed: test_login" }
  ]
}
```

Sending this request is what lets the API run the pending call. Include only `tool_result` blocks, and answer any wait call instead of holding it.